# Thinking on Claude Platform: what depends on the model

Thinking on the Claude API is configured per model. A configuration written for one Claude model has to be checked against the thinking rules of another before it is reused.

**Extended thinking** is set up through request parameters, and `budget_tokens` is among them. That parameter has requirements of its own, so a developer who sends it should confirm that the chosen value meets them.

**Adaptive thinking** is a separate topic in the Claude Platform documentation, with its own setup instructions. It works with effort levels, the settings of the effort parameter that trade cost against quality. Its usage examples are written for Claude Opus 5.6. A developer who searches only for `budget_tokens` can miss it, because extended thinking and adaptive thinking are described apart from each other.

**Running without thinking** is possible on some models. An application that wants to skip thinking can check through the Models API whether its target model is one of them.

**Display** is a further choice. Thinking has display options, and these come with their own beta headers and their own streaming behavior. Picking an option therefore involves two questions: which beta header goes with it, and how it behaves in a streamed response. Certain models also write progress updates, which makes support for them another per-model detail to confirm.

| Question | Where the answer lies |
| --- | --- |
| What must `budget_tokens` satisfy? | Extended thinking requirements |
| How do effort levels apply, with Claude Opus 5.6 examples? | Adaptive thinking |
| Can this model run with no thinking? | The Models API |
| How is thinking displayed and streamed? | Display options and their beta headers |